**Deleting the Claude project you already have open**

When a classic Claude project is open and you decide to remove it, there's no need to go back to your project list. Look beside the pin icon for the "..." button, click it, and pick "Delete." A pop-up asks for confirmation, which you give with "Yes, delete." This is the route from inside the project itself. It removes the project with its chats, files, and instructions permanently, and it isn't available while the project is archived.